An engineer checks request logs and finds create traffic well below 300 per minute and read traffic well below 1,200 per minute. That check clears the endpoint rate limits of Claude Managed Agents, which is in beta, but it does not show that usage is free of other constraints. Two controls that belong to the organization are still in play and need their own review: its spend limits and its usage-tier rate limits.